An agent built on the Claude API normally leaves Claude free, under adaptive thinking, to reason before its first tool call, after any result, or not at all. One kind of request removes that reasoning: the tool call arrives as the first item in the response, with no thinking included. The cause is a `tool_choice` setting that forces a call. Some Claude models reject forced tool use altogether.